`get_weather` is the tool offered in the opening cURL request of a Claude tool-use exchange shown below. The body, sent to the Messages API, has four top-level fields: `model`, `max_tokens`, `tools` and `messages`. The tool definition gives a name, a description and an `input_schema` with one required string, `location`.

```json
{
  "model": "claude-opus-5-6",
  "max_tokens": 16000,
  "tools": [{
    "name": "get_weather",
    "description": "Get current weather for a location",
    "input_schema": {
      "type": "object",
      "properties": {
        "location": {"type": "string", "description": "City name"}
      },
      "required": ["location"]
    }
  }],
  "messages": [{"role": "user", "content": "What is the weather in Paris?"}]
}
```